On Samir's eight-person team at a language-learning company, review habits vary. One engineer always has Claude Code run the tests after a change, another reads the edits by eye, and a new hire does neither. Reminders in the team chat fade within a week.

A shared verification skill solves this. In Claude Code, a skill is a folder with a `SKILL.md` file, and a verification skill runs the tests, reads the diff, checks for weakened tests and reports pass or fail with evidence. Samir builds it once and checks the folder into the project's `.claude/skills` directory. The whole team then inherits it along with the project. Its description triggers it when a finished change matches, so everyone's work is checked the same way, automatically, and nobody has to remember to ask.